Numbers in a paragraph don't stick for one night-shift warehouse supervisor. He wants to see his spending laid out week by week and know at a glance which bills land on which days.

Personal Finance in Claude, the beta feature that Anthropic announced on November 5, 2026, can produce views like these from the bank and card accounts he connects. He can ask for a weekly spending chart, a calendar of what's due, or a dashboard of the numbers he chooses, and Claude builds it. The result isn't fixed: he can keep adjusting it. He might start with the calendar for his bills, then request a dashboard and choose the figures he wants on it.